**The `session.status_idled` webhook**

`session.status_idled` is the webhook event to register when a Claude Managed Agents application that answers custom tool calls moves to production. It takes the place of the streaming event loop, in which the application holds open a stream of session events and replies to each custom tool call as it arrives. That loop works well during development, but it does not survive a restart. In Python, with `kickoff` as the first `user.message` event, the development pattern being replaced begins like this:

```python
with client.beta.sessions.events.stream(session_id=session.id) as stream:
    client.beta.sessions.events.send(session_id=session.id, events=[kickoff])
```